Nonprofit records tend to be scattered: gifts and donors in a donor database, grant files on a shared drive, budgets somewhere else. Claude can list those locations by asking about each record type in turn, displaying the complete list for correction, and confirming once it is stored in memory. What gets stored is a location name, such as the tool in use, with none of the contents of the records themselves. This is the /where-things-live skill from the Claude for Nonprofits plugin in Claude Cowork, which calls for memory to be on and the task to run in the cloud.